`unable to get local issuer certificate`, `unable to verify the first certificate`, and `SELF_SIGNED_CERT_IN_CHAIN` are TLS errors that a Claude Code install can hit when a corporate proxy performs TLS inspection. The fix is to make the install download trust the proxy's certificate authority (CA). On macOS and Linux, that means setting `CURL_CA_BUNDLE` and `NODE_EXTRA_CA_CERTS` to the proxy's CA file. With the Windows PowerShell installer, it means having the proxy's CA certificate in the Windows certificate store.